An organization on Claude Platform with 950 active created workspaces and 200 archived ones can still create more. The archived ones aren't counted, and neither is the default workspace that every organization has, so 50 places remain under the default maximum of 1,000. After those are used, the account team is the contact for a higher number, and further creation attempts fail with status `400` and the message `Workspace limit reached`.